A solutions engineer joins calls at several companies each week and often meets people she has never spoken to. She needs to know about both the business and the individuals on each call.

The weekly-prep-brief skill in the Common Room plugin handles the two separately, using two other skills. For each meeting that the user has confirmed, Claude builds an account snapshot with the account-research skill. It also builds a profile of each external attendee with the contact-research skill. The skill says to do this work in parallel where possible.

The finished brief keeps the same split, with a Company Snapshot and a set of Attendee Profiles under each meeting. A confirmed call with three outside attendees therefore yields one account snapshot and three profiles.